**Sanity check, please: 4 million tokens in and 1 million out on Claude Fable 5.1, no caching. What's the bill, and can I shrink it?**

That job costs $90. Claude Fable 5.1 charges $10 per million input tokens ($40 here) and $50 per million output tokens ($50 here). Submitting the same requests through the Batch API takes 50% off both input and output, which brings the total to $45.

If you later add prompt caching, three more Claude Fable 5.1 rates come into play, each per million tokens: a 5-minute cache write is $12.50, a 1-hour cache write is $20, and a cache read is $0.25. Writes cost more than ordinary input, and reads cost far less.